A prompt-playground tool shows a "how hard should it think" slider beside every Claude model. Its developer keeps a table of starting positions, and for some models the default effort entry is blank. As a workaround, he fills the blanks with `medium`.

That workaround misreads the blank. A model's default effort is the value that the effort parameter takes by default on the Claude API. When a model has no such value, it does not support the effort parameter at all, so the slider should be hidden for that model and no effort value sent.

Where a value exists, it is the right starting position. Claude Fable 5.2 and Claude Mythos 5.1 default to `high`. Claude Opus 5.6, Claude Sonnet 5.6 and Claude Haiku 5.5 default to `medium`. On these five models effort steers adaptive thinking, in which the model decides how much to think.